# Questions and answers about Terpomo Software's Pmitz plugin

**Does Anthropic make the Pmitz plugin for Claude?**
The Claude Marketplace credits it to Terpomo Software. Anthropic's stated role is in the developer tier: the plugin is marked Verified, and Verified plugins come from developers whose identity Anthropic has verified.

**Under which categories is it listed?**
It has two, Engineering and APIs.

**What does the plugin add to an application?**
According to its listing, it adds subscription plans, feature access and usage limits with Pmitz. That can happen on a server of your own or in a sandbox.

**What is the lowercase `pmitz` entry under "What's included"?**
It is the included item that carries out the implementation. Its description opens this way: "Implements subscription plans, feature access and usage limits in an application with Pmitz."

**When is `pmitz` meant to be used?**
The description names four kinds of work: plan entitlements, quotas, seat limits and usage tracking. It applies whether one of these is being added or being changed. A developer revising what a subscription plan entitles a customer to is doing the kind of task it was written for, as is a developer putting usage tracking into an application.

**Does the description mention a programming language?**
Yes. Embedded Java is named as a setting in which `pmitz` is used.